Testing a checkout flow in the browser, a QA analyst named Ingrid wants screenshots of each broken page as files she can attach to bug tickets. On an earlier version of Claude Code, with Claude in Chrome taking the screenshots, the option meant to save them left her with no file.

The option is `save_to_disk` on Claude in Chrome screenshot actions, and before Claude Code 2.1.211 it did nothing. Version 2.1.211 made `save_to_disk` write the image to disk and return the path. After updating, Ingrid gets the location of each saved screenshot and can attach the file from there.

The same release made a second Claude in Chrome change: it hardened file-upload path validation, the checking of paths given for file uploads. That applies when Ingrid's tests upload a file to a page.